# Planning memo: sizing the Claude Fable 5.2 migration for four services

To estimate the work, we sorted our Claude API services by current model. Two Messages API rules apply to every Claude Fable 5.2 request: adaptive thinking is always on, and forced tool use isn't supported. Whether a rule is new depends on the starting model.

| Service | Current model | Always-on thinking | No forced tool use |
| --- | --- | --- | --- |
| Invoice parser | Claude Opus 5 | Breaking | Breaking |
| Research agent | Claude Fable 5 | Not new | Breaking |
| Code assistant | Claude Opus 5.6 | Not new | Not new |
| Browser tester | Claude Fable 5.1 | Not new | Not new |

**Invoice parser.** Claude Opus 5 and earlier Claude Opus models face both rules, so this is the largest job.

**Research agent.** Claude Fable 5, like Claude Mythos 5, already thinks adaptively on every request. Its work is in `tool_choice`: `{"type": "any"}` and `{"type": "tool", "name": "..."}` each return a 400 `invalid_request_error` on Claude Fable 5.2. For schema-valid JSON, it will use `{"type": "auto"}` with `strict: true`, or JSON outputs. Neither option exists for this model in an organization with customer-managed encryption keys.

**Code assistant.** Neither rule is a change from Claude Opus 5.6. The same holds for Claude Opus 5.5, Claude Fable 5.1, and Claude Mythos 5.1.

**Browser tester.** The two rules cost nothing here, but computer use does. Claude Fable 5.1 accepts both the `computer_toolset_20260801` toolset and, with the `computer-use-2025-11-24` beta header, the earlier `computer_20251124` tool. This service uses the earlier tool on the Claude API, so it must move to the toolset. Only on Amazon Bedrock could it keep the earlier tool with Claude Fable 5.2 or Claude Mythos 5.2.